At a game studio, a tools programmer wants to connect the studio's Google Cloud project to its Anthropic organization. She can sign in to the Claude Console every day, so she wonders whether ordinary access is enough to do it herself.

Linking a cloud account in Anthropic's Verification Portal calls for a specific role. In the Claude Console, that role is Admin. On a Claude Team or Claude Enterprise plan, it is Owner or Primary Owner.

One organization may not be the whole picture. The role is needed in every organization that's linked to hers in the portal. If the studio has a second Anthropic organization for its mobile division and the two are linked in the Verification Portal, she needs a qualifying role in both. Before starting, she checks her role in each one, or hands the task to a colleague who holds it everywhere.